`session.status_idle` is a Claude Managed Agents (beta) session event that can arrive slightly before the agent's output files are visible. An indexing lag of about 1-3 seconds separates the event from the moment when files written to `/mnt/session/outputs/` appear in the Files API `files.list` results. Code that gets an empty list right after the event should retry once or twice.